Impel, which builds AI solutions for automotive dealers and OEMs, reduced prep for each monthly dealer business review from 3 to 4 hours to about 30 minutes, according to Anthropic's case study. That is 85% less prep time, achieved with briefs that Claude drafts from Snowflake. Impel also handles 20% more support cases, and the reclaimed time goes to migrations and strategic projects.